Update Bundle Credential is the Claude Tag endpoint in Anthropic's beta organization API that changes a credential held by a Bundle.

```
POST /v1/organizations/claude_tag/bundles/{bundle_id}/credentials/{credential_id}
```

The credential keeps its identifier, and a field left out of the request is unchanged. If any field is refused, no field is stored. A credential whose `read_only` is true is changed in claude.ai instead.